To start the day, a seller can receive a summary from Claude listing meetings for that day, deals about to close, opportunities at risk, and unread threads awaiting a response. The seller can act from it, asking Claude to add a follow-up task, change a stage, or push a close date in Salesforce. Friday's version sums up the week and drafts a manager update. After it has been scheduled, it runs in the background and is reachable wherever Claude is, the Claude app included. This is the daily brief of Anthropic's Salesforce in Claude plugin.